**Seeing which MCP servers and skills Claude users invoke**

Which Model Context Protocol (MCP) servers and skills get invoked, who is using Claude, and what they are doing can all be seen centrally by a security team through Lasso Security. Policies defined by the customer are the basis for classifying each interaction, and a full audit trail is available for compliance. Lasso's integration is built on the Claude Compliance API, which Anthropic provides to Claude Enterprise plans and Claude Platform customers; Claude Platform prompts and model responses are excluded from it.